**From a fetched page to a redirected agent**

Text written by an outsider can travel a short path: it appears on a web page, in an email, or in a ticket, a tool returns it, and a script passes it to the agent. If an attacker shaped that text, it may be an attempt to change what the agent does. The name for this is indirect prompt injection, and it is the reason to distrust tool results when using async tools, which scripts call, in Claude Managed Agents. The beta header is `managed-agents-2026-04-01`.